A few minutes after submitting a big set of product-description requests to Claude, Tomás notices that he used last season's catalog. The job is still running, and he wants it gone so that nobody on his e-commerce team mistakes it for the real one. His first idea is to remove it straight away.

That order of operations doesn't fit how the Claude API handles Message Batches. A Message Batch can be deleted only once it has finished processing. For a batch that is still in progress, the required first step is to cancel it.

Tomás therefore works in two steps. He cancels the in-progress batch, and afterwards he sends the delete request, `DELETE /v1/messages/batches/{message_batch_id}`, with the batch's ID in place of `message_batch_id`. Had the batch already finished processing, he could have gone directly to the delete request.